The `/commercial-legal:customize` skill in Anthropic's claude-for-legal repository has Claude present a map of what can be changed before asking the user what to adjust. The map lists the contents of the commercial contracts practice profile in groups, each with a one-line summary of its current value. There are nine groups: Company / who you are, Risk posture, People, Playbook positions, NDA triage preferences, Review preferences, House style, Workflow, and Integrations.